A coding agent written in TypeScript reads file after file through tools, and its conversation keeps growing. Its author wants the history summarized automatically once the input reaches 100,000 tokens, without writing a summarizing step by hand.

Server-side compaction fits this goal: the Claude API summarizes the conversation itself when a token threshold is reached. With the TypeScript SDK for API version `2026-10-21`, it is configured on the beta tool runner next to the usual runner parameters:

```typescript
const runner = client.beta.messages.toolRunner({
  // ...
  betas: ["compact-2026-01-12"],
  context_management: {
    edits: [{ type: "compact_20260112", trigger: { type: "input_tokens", value: 100_000 } }]
  }
});
```

The `betas` entry enables the beta. The `compact_20260112` edit requests compaction, and its `input_tokens` trigger holds the threshold, which has to be 50,000 tokens or more. This configuration replaces the removed client-side `compactionControl` option.